**A quarterly report in sequence, using the Earnings Reviewer plugin**

Several skills in Earnings Reviewer, a plugin in the Claude marketplace, suit different moments around a company's quarterly earnings. This timeline places five of them, following the descriptions in the plugin's listing.

**Before the company reports.** The earnings-preview skill builds pre-earnings analysis containing estimate models, scenario frameworks and key metrics to watch. It is used at this point to prepare positioning notes and to set up bull/bear scenarios, meaning optimistic and pessimistic cases.

**When new data arrives.** The model-update skill brings fresh information into a financial model. Quarterly earnings are one such input, and management guidance, macro changes and revised assumptions are others. The skill adjusts estimates, recalculates valuation and flags material changes.

**Whenever a spreadsheet needs checking.** An analyst can have audit-xls look for formula accuracy, errors and common mistakes. Its scope can be a selected range, a single sheet or the entire model, and it includes financial-model integrity checks such as whether the balance sheet balances.

**Once the results are available to write up.** For companies already under coverage, earnings-analysis creates a professional equity research earnings update report analyzing the quarter. These reports run 8-12 pages and 3,000-5,000 words and follow a fast-turnaround format.

**For the morning meeting.** The morning-note skill drafts a concise note on overnight developments, trade ideas and key events for coverage stocks, which are the stocks an analyst follows. It is designed for the 7am morning meeting format, described as tight, opinionated and actionable.